A screenshot or vector drawing attached to an eval case appears inline in the full report viewer of the claude-api skill's hill-climbing workflow for Claude apps. Structured data and plain text are treated differently: they go inside a `<pre>` element. Either display can be switched with a Hide/Show toggle. The inline treatment corresponds to attachment kinds `image` and `svg`, and the preformatted one to `json` and `text`.